"If we switch the agent to a different model, do we lose the timeline?" A developer at a genealogy site asks this about a family-tree research agent that runs as Managed Agents sessions on the Claude API. He has been pinning one model out of caution.

The timeline is OpenTelemetry tracing: spans, each recording one step, such as `anthropic.session.turn` for an agent turn and `anthropic.model_request` for a model request inside it.

Pinning is unnecessary for this purpose. On each platform where OpenTelemetry tracing of Managed Agents is available, namely the Claude API, Claude Platform on AWS, and Claude Models on Google Cloud (Anthropic managed), it applies to all models. He can change models and keep grouping spans by `anthropic.session.id` to see a whole session with all its threads, even across traces.